Under the `report-pack` skill in Anthropic's Small Business plugin, every scheduled run repeats Steps 1 through 3: building the report pack with `report-builder`, adding the `business-pulse` context snapshot, and delivering both as one briefing. It does so with no questions, no re-confirmation and no cadence offer. The skill explains: "A scheduled report that asks the owner anything has stopped being scheduled."